`<request>` tags mark where the ticket text goes in Anthropic's ticket routing prompt template for Claude. In Python, an f-string fills the slot with the function's argument (excerpt):

```python
def classify_support_request(ticket_contents):
    classification_prompt = f"""You will be acting as a customer support ticket classification system.
        ...
        <request>{ticket_contents}</request>
        ...
        """
```

The variable is spelled differently elsewhere: `ticketContents` in TypeScript, C#, Go and Java, and `$ticketContents` in PHP.